# Questions and answers: user data as a defensible advantage

These answers report the advice that Anthropic's Founder's Playbook for building an AI-native startup gives to founders at the Scale stage, when a product is heading from thousands of users to millions.

**What does the playbook mean by compounding value?**
It means a loop. Users generate behavioral signals as they work, such as which outputs they accept and which they reject, and those signals inform the product roadmap. An improvement makes the product more useful, usefulness brings more usage, usage creates more feedback, and feedback drives further improvement.

**Why couldn't a competitor simply copy the data?**
The playbook argues that the data is time-locked, context-specific and impossible for a copycat to recreate. As it puts the point, "you simply can't buy the behavioral fingerprint of thousands of users who've been refining their workflows inside your product."

**What part does Claude play?**
Three tasks are named. Claude can help audit whatever user interaction data the startup has collected, pick out the highest-signal behavioral patterns in it, and design the feedback loop that turns ongoing usage into systematic model improvement.

**Is there a way to record the edge cases that set a product apart?**
A separate exercise covers this. The founder chooses one edge case in their vertical that a generic competitor would definitely get wrong, then builds a dedicated test case for it with Claude Code. The playbook specifies that this is not a unit test and that it should rest on a scenario the founder has really encountered. New cases of the same kind join the suite as they appear, and the playbook describes the result as "a map of your moat."